Working for a construction estimating firm, Bram is listing the saved agents that his coordinating agent may call on. One should be referenced at a particular version, and he also wants the coordinator itself on the list.

The beta Claude Managed Agents API supports both in a `predefined_agents` list. Each entry is a `BetaManagedAgentsMultiagentPredefinedAgentParams`, which takes one of three forms:

- An agent ID string.
- An `agent` reference with an optional `version` (`BetaManagedAgentsAgentParams`).
- `self`, standing for the agent that owns this configuration (`BetaManagedAgentsMultiagentSelfParams`).

Bram uses plain ID strings where the version does not concern him. For the versioned helper he writes an `agent` reference, because that is the form described as carrying `version`. For the coordinator he uses `self`, which points to the owner of the configuration.